# Model IDs on the Amazon Bedrock Mantle endpoint

Claude Code can reach Amazon Bedrock through the Mantle endpoint, which is turned on with `CLAUDE_CODE_USE_MANTLE`. Mantle keeps a model lineup of its own, apart from the standard Amazon Bedrock catalog, and this affects which model IDs are valid.

In the standard catalog, a model can be specified by an inference profile ID such as `us.anthropic.claude-sonnet-4-6`. Inference profile IDs of this kind do not work on Mantle. A model ID carried over from a standard Amazon Bedrock setup can therefore fail once requests go to Mantle.

The failure is a `400` error that names the model ID. When Mantle returns that error, it means the named model is not one that Mantle serves.

The correction depends on how Claude Code connects.

**Direct connections.** Without a gateway, you choose between two fixes. The first is to replace the ID with a Mantle-format ID for a model in Mantle's lineup. The second is to run Mantle alongside the Amazon Bedrock Invoke API. In that arrangement, IDs in formats other than the Mantle format are sent to the Invoke API instead.

**Gateway connections.** A gateway is a service placed between Claude Code and Amazon Bedrock. If your requests pass through one, ask the person or team operating it which model IDs you should use.

The first step after a Mantle `400` that names a model is therefore to establish whether a gateway is involved, because the two cases have different fixes.